**I always thought `ant` profiles only mattered to `ant`. Why would our self-hosted Claude Managed Agents admin care which one is my default?**

The default profile matters to Claude Code too. `cma-server-admin login` signs you in through your identity provider and writes an `ant` CLI profile named `cma-server`. If that profile is the default and you also use Claude Code, Claude Code can send your token to the Claude API.

Make sure that some other profile is the default, and pass `--profile cma-server` on the `ant` commands that should use the login profile. (`ant beta:worker` commands ignore that flag and reach the server through `ANTHROPIC_BASE_URL`.) A separate rule also applies: don't run Claude Code in the terminal where `ANTHROPIC_BASE_URL` points to your server, because Claude Code reads that variable.